Claude, Anthropic's family of AI models, became available in Microsoft 365 Copilot according to an announcement Microsoft made on September 24, 2025. Anthropic published its own article the same day, titled "Claude is now available in Microsoft 365 Copilot," and said the move brought Claude to millions of enterprise users through Microsoft's productivity platform.